**A plugin is just prompts and settings, isn't it? Is there any risk in installing one I found online?**

There can be, because a Claude plugin may contain more than that. Plugins can include local MCP servers, which run on your computer with the same permissions as any other program you run. A plugin's local MCP server runs in Claude Cowork and Claude Code, though not in chat. For that reason, install plugins only from sources you trust.

If your organization is on an Enterprise plan, your admin may also have limited your options, either by restricting which plugins you can install or by disabling local MCP servers entirely.